Not every conversational Claude application is slow in the same way. A user who needs an agent's completed work is waiting until the task ends, whereas a user of a streaming chat is usually waiting for the reply to start appearing. The `/claude-api latency-optimize` workflow matches a default measure to each case: the whole task's time for the chat or agent whose user wants the finished result, and time to first visible output for the chat that streams.